**Q: What types make sense for the fields of a feedback classifier in Python? I'm unsure about tags in particular, since one comment can touch several topics.**

Make the tags a list of strings. With structured outputs on the Claude API, Claude's response follows the schema you send, and in the Python SDK that schema can be a Pydantic `BaseModel` subclass. This `Classification` model covers customer feedback:

```python
from pydantic import BaseModel


class Classification(BaseModel):
    category: str
    confidence: float
    tags: list[str]
    sentiment: str
```

Both `category` and `sentiment` are plain `str` values. The `confidence` score is a `float`, and `tags` is a `list[str]`, which leaves room for a comment that covers more than one topic. Hand the class to `client.messages.parse()` as `output_format=Classification`, with a supported model such as `claude-opus-5-6`.